An accumulated stream returns the non-streaming `Message`, and that helper shape is one thing a contributor to Anthropic's TypeScript SDK keeps matched with the other Claude SDKs. Header semantics and strings visible to the model fall under the same requirement. So do client-side policies such as the non-streaming `max_tokens`/timeout guard, on the condition that the TypeScript SDK has them. The scope of this matching is set out in CLAUDE.md, the contributor file of the anthropic-sdk-typescript repository.